Strict mode for Claude API tools, formally strict tool use, fits four needs: validating tool parameters, building agentic workflows, ensuring type-safe function calls, and handling complex tools with nested properties. A developer opts in by adding `strict: true` to a tool definition, which makes Claude's inputs for that tool follow its JSON Schema. The parameters are guaranteed to be type-safe when the response's stop reason is `tool_use`.